**What can I actually learn from the body of a Claude storage webhook? I'd like to build a Slack-style alert from it.**

Which bucket, which organization, and whether it failed or recovered. Here is an organization webhook event (beta) for customer-owned storage:

```json
{
  "type": "event",
  "id": "whe_2b7e9d4c1a6f8035e2d9b6c3a0f51e84",
  "created_at": "2026-12-02T06:41:19.305127Z",
  "data": {
    "type": "external_storage.failed",
    "id": "estrg_01SDCCSbTxrXDpWc1phhtcfK",
    "organization_id": "org_011CZkZBj9RsYd3wNcHvKq6t"
  }
}
```

The bucket's ID is `data.id`, prefixed `estrg_`, for both `external_storage.failed` and `external_storage.recovered`. The event gives neither the cause of the failure nor the workspaces that use the bucket. Avoid labeling `created_at` as the check time in your alert: it records when Anthropic first tried to send the event, not when the daily check ran, and it can include fractional seconds.